**Analytics Chat in Claude only covers billing and cost questions, right?**

No, spend is one of five topics that Anthropic names for it. Analytics Chat, the Claude Enterprise feature for asking plain-language questions about an organization's usage, takes questions about adoption, spend, seats, connectors or skills. The example that Anthropic shows in the Claude changelog is not about money at all: Analytics Chat answers which groups are most active. An admin can therefore ask about connectors or seats in the same place where they ask about spend.